**Worked example: estimating savings for a research agent**

Suppose a team runs 1,000 research tasks through a single Claude Opus 5.5 agent at `medium` effort on the Claude API. They are considering the elapsed-time technique, which adds a sentence telling the agent that time matters and a clock of elapsed seconds before each request.

The closest measurement is DRACO, a deep research benchmark of 100 tasks in 10 domains, scored from 0 to 100 against expert-written rubrics. There the average cost per task dropped from $1.13 to $0.44.

```text
without the changes: 1,000 x $1.13 = $1,130
with the changes:    1,000 x $0.44 = $440
```

On the typical task, meaning the median of per-task ratios, cost was 60% lower and time 47% lower. The price was a score 4.1 points lower, with a 95% interval of 2.9 to 5.2 points lower.

Three checks come before trusting the estimate.

First, compare caching. The costs assume a cache breakpoint at the end of every request and the 5-minute lifetime. Each request then reads its predecessor's prompt from the cache and writes the remainder, while the first request, or one that starts over 5 minutes after the previous one, writes everything.

Second, don't convert 47% into minutes from someone else's setup. The savings are ratios because tool speed affects the total and the team's tools will differ.

Third, treat the time saving as probably a little high. The measured runs passed tool use through an Anthropic-internal safety check that customer requests don't have, which probably makes the DRACO time savings look slightly larger.